**Why MCP icons cannot be loaded blindly**

An SVG file can contain executable JavaScript, so software that consumes icons in the Model Context Protocol (MCP) MUST handle SVGs with appropriate precautions. The origin of an icon matters as well: a consumer MUST take steps to make sure the serving URL belongs either to the client/server's own domain or to a trusted one. Both obligations appear in SEP-973, the proposal created 2025-07-15 that added `icons` to implementations, tools, resources and prompts.